**Suggesting a plugin before the first message**

A marketplace operator who wants Claude Code users to hear about a plugin as soon as a session opens, before they type anything, should base the suggestion on the directory they are in. If that directory matches and the user doesn't have the plugin yet, Claude Code prints a single-line notification at session start, assuming an administrator has allowlisted the marketplace for terminal use. Among the relevance signals in a plugin's `marketplace.json` entry, the one that triggers this early notice is `cwd`.